**Q: I've got Messages API streaming working. At what point should I change the little waiting message on screen? After the tool call finishes arriving?**

Change it earlier, when `content_block_start` arrives. That event is the first one of a streamed `tool_use` block (the part of the response that holds a tool call), and it already contains the tool's name. Use it to update your status line, the one line of text your UI shows while the user waits. Show the chosen tool in words the user understands: when the name is `lookup_project_status`, display "Looking up project..." rather than the identifier. The tool's input is still arriving in pieces at that point, and the status line doesn't need it.